A second-grade teacher who has just been moved to fifth grade has nothing on file for next week's fractions lesson. She needs a plan she can teach from, something to hand to students, and a way to record what she notices as they work.

The `k12-lesson-plan-creation` skill, published in Anthropic's GitHub repository anthropics/k12-teacher-skills and included with Claude for Teachers, is written for this request. It produces three things: a teacher-ready, standards-aligned lesson plan, student-facing materials, and a teacher observation template. It serves K-12 teachers who need a lesson built from scratch in one of four subjects: math, ELA (English language arts), science or social studies. Each subject has its own pedagogy, kept in a subject-specific reference file, and the skill routes her fractions request to the math one.